The rate limit on Get Plugin Marketplace (`GET /v1/organizations/plugin_marketplaces/{marketplace_id}`), a Claude API endpoint for Claude Enterprise organizations, is 300 requests per minute. It is counted for the organization in which the key was created. When the key has no organization of its own, the count applies to the parent organization. The allowance is not reserved for this endpoint: all Plugins API `GET` requests and validation requests share it.